The memory tool, which lets Claude save information to files and read it back in later conversations, is available on all models through the Messages API. Its supported models include `claude-opus-5-6`, `claude-sonnet-5-6`, `claude-haiku-5-5` and `claude-fable-5-2`, along with earlier versions such as `claude-opus-4-5-20251101` and `claude-haiku-4-5-20251001`. A developer therefore does not have to pick a particular model family to use it.